Six tools appear on one Claude marketplace page devoted to arXiv pre-prints. Two of them have names ending in "search": `embedding_similarity_search` and `full_text_papers_search`. The other four are `agentic_paper_retrieval`, `get_paper_content`, `answer_pdf_queries` and `read_files_from_github`. The listing that names this set of six is alphaXiv, which describes itself as providing fast search and full-text access over arXiv pre-prints.